**Q: Claude knows plenty about branding in general. How do I make sure a brand skill built in Claude Cowork follows our rules rather than generic best practice?**

Point it at your own documents in two ways. First, attach your brand folder so that it appears as a folder chip in Cowork's chat bar, for example Brand / System-Source. Second, write "in this folder" in the prompt, as in "Turn the brand docs in this folder into a shared skill called /on-brand." The chip and the phrase together tell Claude that your guidelines are the authority for the skill, not what it knows about branding in general.